**Interpretable reasoning as a reason to moderate with Claude**

Interpretable reasoning, in content moderation, means clear explanations behind each decision. Claude supplies it by generating detailed and coherent justifications that an application can give to users or regulators. This transparency is important for building trust and ensuring accountability in moderation practices. Needing such explanations is a key indicator for choosing Claude over a traditional machine learning or rules-based approach.